The `browser-toolset` directory of Anthropic's claude-quickstarts repository holds an example browser driver in both Python and TypeScript. A driver is the component that operates the browser for the beta browser toolset in Anthropic's SDKs. This example controls Chromium through the Chrome DevTools Protocol (CDP). It isn't production code. The location is https://github.com/anthropics/claude-quickstarts/tree/main/browser-toolset.